**Q: I brought my chats to another computer with a Claude Desktop export. When I click an artifact in one of them, the side panel is blank. Is the file corrupted?**

The file is likely fine. In Claude Desktop connected to Claude for Government, the export zip file leaves out the artifacts that Claude made, apart from the output files that Claude built them from. An artifact in an imported chat or Cowork task therefore opens an empty side panel.

To get it back, open that chat or task and ask Claude to make the artifact again. If you still have the old computer and want to keep a design or deck, export that design or deck there first.